Some internal company messages are not a 3P update, a newsletter or an FAQ, the three standard formats. Anthropic's internal-comms skill, published on GitHub in the anthropics/skills repository, covers these remaining cases with a separate set of instructions telling Claude how to write them. The instructions are kept in the skill's examples folder, at `skills/internal-comms/examples/general-comms.md`.